**Layout of the example RAG prompt in the Claude Academy Vertex AI course**

The example retrieval-augmented generation (RAG) prompt in the Claude Academy course on Claude with Google Cloud's Vertex AI has three parts in a fixed order. It opens with the instruction "Answer the user's question about the financial document." The user's question comes second, wrapped in `<user_question>` tags. The chunk of document text retrieved from the vector database comes last, wrapped in `<report>` tags.

```
Answer the user's question about the financial document.

<user_question>
(the user's question)
</user_question>

<report>
(the retrieved chunk)
</report>
```